# Troubleshooting Claude for Word: four common situations

These entries cover Claude for Word, the Word add-in generally available on Pro, Max, Team, and Enterprise plans.

## A preference saved in Excel or PowerPoint has no effect in Word

**Cause:** Instructions are the persistent preferences that the add-in applies to conversations, and Word's are separate from those set in Excel or PowerPoint.

**Fix:** In Word, open Settings in the add-in sidebar and enter the preference in the Instructions field. It then applies to every conversation in Word, and to Word alone.

## A tracked edit from Claude is not what you wanted

**Cause:** In tracked changes mode, Claude's edits land as tracked revisions that await your review, and this one missed the mark.

**Fix:** Revert it with Word's ordinary undo shortcut. Press Cmd+Z on a Mac or Ctrl+Z on Windows.

## A long session continued in a new conversation

**Cause:** This is auto-compaction. The add-in automatically compacts longer conversations into new conversations so that it does not run out of context.

**Fix:** None is required. The add-in manages long sessions for you so that one conversation can cover a whole workflow.

## Staff have no individual Claude accounts to sign in with

**Cause:** A self-service install ends with signing in to a Claude account, which doesn't suit an organization that sends its AI traffic through another platform.

**Fix:** Ask your admin about a third-party connection. When an organization routes AI traffic through Amazon Bedrock, Google Cloud Vertex AI, Microsoft Foundry, or an LLM gateway, the admin can deploy the add-in without individual Claude accounts.